Visiting a housing agency for a week of training sessions, Lena opens Claude for Government on the agency's network and tries to sign in with her home department's account. She never gets past the sign-in screen and assumes she mistyped something.

The housing agency uses tenant restrictions, a Claude for Government feature in which the network proxy adds an `Anthropic-Allowed-Tenant-Ids` header listing the tenants allowed from that network. The check applies at sign-in as well as on later requests. A user signing in to a tenant that is not on the list therefore sees the refusal at the sign-in screen, not after authentication completes. Lena's page is titled **This account isn't permitted from this network**, and it tells her to sign in with an authorized account or contact the IT administrator. It does not say which tenants are permitted.